To locate the fix when a customer support AI agent misbehaves in production, Delight.ai's engineers look at three things together: the conversation log, the system prompt, and a side-by-side view of expected and actual behavior. Software engineer Clara Park said the team then passes the analysis through Claude Opus to pinpoint what to change. The internal tool that gathers and displays this material was built with Claude Code and is the team's conversation debugger.